**Q: I'm new to drug development. Will a Clinical Trial Forecast report explain the jargon and include a glossary at the back?**

By default it won't teach the concepts, and the guide allows no glossary. The report style guide of Anthropic's clinical-trial-forecast skill (anthropics/life-sciences repository) writes for the audience that the request names, which by default is drug-development decision makers and clinical-development specialists. It calls for context rather than a primer, so concepts such as an estimand or non-responder imputation are not explained.

Each abbreviation is defined once, in place, the first time it appears. Only standard terms of art are used, such as Phase 2 dose-ranging study, pivotal trial, estimand and ITT. Invented labels such as "decision trial" or "go bar" are never allowed.